**The `excel-demo/agent` folder**

`excel-demo/agent` is a folder in the anthropics/claude-agent-sdk-demos repository that holds an agent specialized for Excel. The agent does its spreadsheet work through the xlsx skill, a set of files kept under `.claude/skills/xlsx/` in the same folder. With that skill, the agent can create spreadsheets, read and analyze their data, modify existing ones while preserving formulas, and recalculate formulas using LibreOffice.